**Checking that a new Google connection reached a Claude Tag channel**

After connecting Google Drive, Google Calendar, or Gmail to Claude Tag, you'll want evidence that Claude can see the service. Two conditions apply to the test: pick a channel in which the Google connector is turned on, and open a fresh thread there rather than replying in an old one. Then ask Claude to report its access with this message:

```text
@Claude what can you access from this channel?
```

The same question serves for connectors set up through Google sign-in and for those set up with a GCP service-account key.